"How do I ask for page two?" A junior developer at a publishing house has fetched the first batch of roles from her Claude Enterprise organization and has been guessing at numbers such as 2 and 3 to reach the rest.

List RBAC Roles (`GET /v1/organizations/rbac_roles`), the beta Claude API endpoint for listing role-based access control roles in Claude Enterprise organizations only, pages with a cursor. A cursor is a token that the server hands back to mark the next page. Each response carries it in `next_page`, and the next request passes it in the optional `page` query parameter. If the first response contains `"next_page": "eyJjdXJzb3IiOiAicmJhY19yb2xlXzAxIn0"`, her second request is:

```bash
curl "https://api.anthropic.com/v1/organizations/rbac_roles?page=eyJjdXJzb3IiOiAicmJhY19yb2xlXzAxIn0" \
    -H 'anthropic-version: 2026-10-21' \
    -H "Authorization: Bearer $ANTHROPIC_API_KEY"
```

She repeats this with each new token.